# Code review: a production caller that passes the bare agent ID

**Submitted change** (Python SDK, Claude Managed Agents, ticket-routing service):

```python
session = client.beta.sessions.create(
    agent=AGENT_ID,
    environment_id=ENV_ID,
)
```

**Comment 1, blocking.** A plain string in `agent=` resolves to the latest version of the agent. In Claude Managed Agents the system prompt lives on the server, and each `agents.update` call creates a new version. That call has no built-in approval workflow, and any API key in the workspace can make it. As written, this service would start using a colleague's experimental prompt on the very next session after the update, with nobody having reviewed it.

**Comment 2, requested fix.** Pin the session to an explicit version, and read that number from config. Here `PINNED_VERSION` stands for the config value:

```python
session = client.beta.sessions.create(
    agent={"type": "agent", "id": AGENT_ID, "version": PINNED_VERSION},
    environment_id=ENV_ID,
)
```

**Author's reply.** Should we stop people from creating versions instead?

**Comment 3.** That isn't necessary once production callers are pinned. Anyone can create v2, v3 or v10, and those versions sit on the server receiving no traffic. The item under change control is the pinned number. A version reaches production only when that config value is updated through our normal review process.

**Comment 4, context.** With this fix, promoting a prompt means editing a version number in config and leaving production code alone. The reviewer approves a number where a code diff used to be, and all runners pick up the change. An unguarded update call is the price of not needing a deploy, and we accept the same tradeoff with feature flags and any other config that is managed through an API.